**How common is it for nobody in particular to own AI spending?**

Accenture's Tokenomics research from September 2026 found that 42% of organizations relied on shared accountability between IT and finance, with no single owner responsible for AI costs and outcomes. Anthropic cited this finding in its September 14, 2026 article "Deploying AI from pilot to production," which introduces a guide it wrote with Accenture. The 42% figure covers both sides of the ledger: in those organizations no single owner was responsible for what AI cost or for the outcomes it produced.